Two jobs run against a retailer's Claude Enterprise organization: a nightly report that lists plugins, and a release pipeline that uploads new plugin versions. The engineer who owns both needs to decide what credentials each should hold.

Both jobs use the Plugins API, whose endpoints require an Enterprise Admin API key. A scope is a permission attached to that key, and two scopes map onto the HTTP methods. `GET` endpoints accept `read:plugins`, while `POST` and `DELETE` endpoints accept `write:plugins`. A key carries either scope or both, and two other scopes also allow reads.

For the nightly report, which only calls `GET /v1/organizations/plugins`, a key with `read:plugins` is enough. The release pipeline calls `POST /v1/organizations/plugins/{plugin_id}/versions`, so its key needs `write:plugins`. If the pipeline also looks up existing versions first, it can hold both scopes.